Kenji is building an admin dashboard that shows whether each encryption key is in use. His mock data treats that status as a true-or-false flag and the dates as plain numbers, and he wants the mock to match real replies.

The response from Create External Key in the Claude API (`POST /v1/organizations/external_keys`) uses different shapes. Its example includes these fields:

```json
{
  "attachment": {
    "type": "attached"
  },
  "created_at": "2024-10-30T23:58:27.427722Z",
  "geo": "us",
  "updated_at": "2024-10-30T23:58:27.427722Z"
}
```

`attachment` is an object, so Kenji reads `attachment.type`, which is `attached` or `unattached`. It reports whether any workspace uses the key config to encrypt its data, counting live and archived workspaces but not deleted ones. An `unattached` config is inert and can be deleted. `geo` is the data residency geo, and `us` is the only supported value. Both timestamps are date-time strings.